`{ type: "agent", id, version }` is the pinned form of the `agent` field for Claude Managed Agents sessions. It makes the session run the named version of the agent. The string shorthand `agent: agent.id` behaves differently, because it resolves to whichever version is latest. The agent object returned by `client.beta.agents.create()` supplies both values for this TypeScript call:

```ts
const session = await client.beta.sessions.create({
  agent: { type: "agent", id: agent.id, version: agent.version },
  environment_id: environmentId,
});
```